A successful return from `joinSession` followed by silence, with `onSessionJoin` never called, points to one cause in a Zoom Video SDK app for Windows. According to the troubleshooting guide in Claude's Zoom plugin (anthropics/knowledge-work-plugins), callbacks that fail to fire mean the app lacks a Windows message loop. Adding the code below resolves it: `PeekMessage` is called with `PM_REMOVE`, each message is translated and dispatched, and `Sleep(10)` follows each pass.

```cpp
while (!done) {
    MSG msg;
    while (PeekMessage(&msg, NULL, 0, 0, PM_REMOVE)) {
        TranslateMessage(&msg);
        DispatchMessage(&msg);
    }
    Sleep(10);
}
```